**Giving an agent only the connections it uses**

An inventory assistant for a retail chain calls one backend API, uses an MCP server configured on the agent, and installs libraries. Its developer wants those connections open and the rest closed.

Claude Managed Agents (beta) recommends `limited` networking with an explicit `allowed_hosts` list on the cloud environment, the configuration for the agent's sandbox. In Python:

```python
environment = client.beta.environments.create(
    name="api-access",
    config={
        "type": "cloud",
        "networking": {
            "type": "limited",
            "allowed_hosts": ["api.example.com"],
            "allow_mcp_servers": True,
            "allow_package_managers": True,
        },
    },
)
```

The list admits the backend host. The two flags add the agent's configured MCP server endpoints and a set of public package registries and code hosts. This follows the principle of least privilege: grant the minimum network access the agent requires. The developer should also audit the allowed hosts regularly.